**Q: The Linear bridge quickstart for Claude Managed Agents deletes `linear_route_sig` after it delivers a reply. Doesn't that make its in-memory record of delivered sessions and its lock redundant?**

They aren't redundant. `linear_route_sig` is the single-use HMAC in session metadata that shows the bridge started the session, and removing it is a remote call that can fail. Event-level deduplication doesn't close the gap either, because two idle events for the same session carry different event ids. So the bridge in `managed-agents/linear` of anthropics/claude-quickstarts adds two local guards: it remembers delivered sessions in memory, and it takes a per-session lock right after verifying the route signature.